Semester after semester, a coding bootcamp piles up Claude workspaces for finished cohorts. An administrator wants a cleanup script that clears out old ones and their uploaded files, instead of clicking through each.

The Claude Compliance API handles this for projects in the new projects experience. On December 11, 2026, it gained the ability to delete those projects and their files.

Deletion reaches further than the project. Removing such a project also deletes its remote sessions, and that can affect chats that continue in them. An instructor still answering a former student's question in one of those sessions could be disrupted. The script should therefore run in order: confirm that no ongoing chat depends on the project's remote sessions, export everything that must be kept, and only then delete the project or file.